**Security review asks why our issuer accepts 24-hour tokens. What do I tell them?**

*The Anthropic federation issuer for our Entra tenant has `max_jwt_lifetime_seconds` at `86400`. App Service apps with managed identities and AKS pods with Entra Workload Identity both call the Claude API.*

For that mix, `86400` is the right value: managed identity tokens carry up to 24 hours between `iat` and `exp`, and this setting covers both paths.

Your reviewers do have a point. The longer the accepted lifetime, the longer a leaked Entra token can still be exchanged for an Anthropic access token. Two measures address it. Keep the federation rule's match on `oid`, the managed identity's object ID, tight, which limits the identities that can exchange a token. If a token leaks, disable the federation rule.